**Annotated listing: a Slack OAuth credential, layer by layer**

In Claude Managed Agents, a vault stores the credentials that an agent's sessions use for MCP (Model Context Protocol) servers. The Java SDK exposes vaults under its beta namespace, `client.beta()`. The listing below adds a credential for the Slack MCP server to an existing `vault`, and it has three layers of builders.

```java
var credential = client.beta().vaults().credentials().create(vault.id(),
    CredentialCreateParams.builder()                                   // (A)
        .displayName("Alice's Slack")
        .auth(BetaManagedAgentsMcpOAuthCreateParams.builder()          // (B)
            .mcpServerUrl("https://mcp.slack.com/mcp")
            .accessToken("xoxp-...")
            .expiresAt(OffsetDateTime.parse("2026-04-15T00:00:00Z"))
            .refresh(BetaManagedAgentsMcpOAuthRefreshParams.builder()  // (C)
                .tokenEndpoint("https://slack.com/api/oauth.v2.access")
                .clientId("1234567890.0987654321")
                .scope("channels:read chat:write")
                .refreshToken("xoxe-1-...")
                .clientSecretPostTokenEndpointAuth("abc123...")
                .build())
            .build())
        .build());
```

**(A) The outer layer** labels the credential and holds its `auth`. The `displayName` here belongs to the credential alone. The vault has a separate `displayName`, which was set on `VaultCreateParams.builder()` when the vault was made.

**(B) The middle layer** describes current access: the MCP server that the credential is for, the access token, and the moment that token expires, given as an `OffsetDateTime`.

**(C) The inner layer** gathers the settings for refreshing the token. It names the OAuth token endpoint, the client ID and the refresh token. Scopes go into a single string with spaces between them, so two scopes read `"channels:read chat:write"`. The client secret is passed through `clientSecretPostTokenEndpointAuth`.

Layers B and C each contain a URL, and the two point at different services. `https://mcp.slack.com/mcp` is the MCP server and goes in `mcpServerUrl`. `https://slack.com/api/oauth.v2.access` is Slack's OAuth token endpoint and goes in `tokenEndpoint`. Both addresses mention Slack, so check which builder each one sits on.